**Attaching metadata to a document cited by Claude**

Metadata such as an author or a revision note often accompanies a document sent to the Claude API with citations turned on. Packing it into the `document` block's `title` runs into that field's length limit. The better home is `context`, which can carry the metadata as text or as JSON converted to a string. Both fields are optional and reach the model, while cited passages come only from `source`.

```json
{
  "type": "document",
  "source": {"type": "text", "media_type": "text/plain", "data": "The sky is blue."},
  "title": "My Document",
  "context": "Author: field team. Second revision.",
  "citations": {"enabled": true}
}
```